Starting from a plain Python list of prompts, a few lines queue them all for asynchronous processing by `claude-opus-5-6` on the Claude API. Import `anthropic` along with the `Request` and `MessageCreateParamsNonStreaming` types, construct the client, and wrap each prompt. The final step is the Anthropic Python SDK's Message Batches API method, `client.messages.batches.create`.

```python
import anthropic
from anthropic.types.message_create_params import MessageCreateParamsNonStreaming
from anthropic.types.messages.batch_create_params import Request

client = anthropic.Anthropic()
prompts = ["Describe photosynthesis", "Explain tides"]

message_batch = client.messages.batches.create(
    requests=[
        Request(
            custom_id=f"request-{i}",
            params=MessageCreateParamsNonStreaming(
                model="claude-opus-5-6",
                max_tokens=16000,
                messages=[{"role": "user", "content": prompt}]
            )
        )
        for i, prompt in enumerate(prompts, start=1)
    ]
)
```